Before pointing an AI query-writer at real company tables, backend developer Ifeoma wants a small practice database with known contents, so she can tell at a glance whether an answer is right.

The Claude Cookbook notebook "How to make SQL queries with Claude" builds one with Python's `sqlite3`. `sqlite3.connect("test_db.db")` connects to the file or creates it if it doesn't exist. An `employees` table gets the columns id, name, department and salary. `executemany` loads the rows, and `conn.commit()` follows. The notebook inserts five rows; two are shown here.

```python
import sqlite3

conn = sqlite3.connect("test_db.db")
cursor = conn.cursor()
cursor.execute("""
CREATE TABLE IF NOT EXISTS employees (
id INTEGER PRIMARY KEY,
name TEXT,
department TEXT,
salary INTEGER
)
""")
sample_data = [
    (1, "John Doe", "Sales", 50000),
    (2, "Jane Smith", "Engineering", 75000),
]
cursor.executemany("INSERT INTO employees VALUES (?, ?, ?, ?)", sample_data)
conn.commit()
```

Ifeoma can now run Claude's generated SQL against this table.